**Our agents run in a workspace we made ourselves, and I hold the `developer` organization role. That's enough to add `wag` credentials, right?**

The `developer` organization role grants that permission in the Default Workspace; in any other workspace, it comes from the Workspace Developer role. What matters for workload authorization grants (the Claude Managed Agents beta, available by request, that lets agents reach MCP servers as themselves) is permission to create vaults and credentials in the workspace where your agents run. For your custom workspace, get the Workspace Developer role there.

Authenticate in one of three ways: CLI sign-in, Workload Identity Federation, or a Developer API key. An Admin API key won't work, since Admin keys aren't supported for this.